**Settle a lunch argument for us. My coworker says the `name` field on a Claude API tool is only an internal ID, so shorter wins and `weather` beats `get_current_weather`. I disagree but can't say why.**

You have the better side. The recommendation for tools defined in the Claude API is to use specific names, and `get_current_weather` is better than `weather`. The bare noun names a topic and stops there: it could mean today's conditions, a forecast or past records. The longer name states the action and what comes back. Other names in the same clear, descriptive style are `search_database` and `send_email`. Whichever name you pick, the tool still requires a description and a JSON Schema for its inputs, so a specific name works alongside those two and does not replace them.